Amara is adding presentation viewing to a sales-training app and is staring at an empty handler that runs when someone's sharing state changes. She wants to know what to check first and where the details come from.

In the Zoom Video SDK for Windows, that handler is `onUserShareStatusChanged`. It receives a share helper, the user, and `pShareAction`, an `IZoomVideoSDKShareAction` that represents a specific share stream. The Zoom plugin's video-sdk/windows skill has the handler return early if `pShareAction` is null, then read the status from it:

```cpp
void onUserShareStatusChanged(IZoomVideoSDKShareHelper* pShareHelper,
                               IZoomVideoSDKUser* pUser,
                               IZoomVideoSDKShareAction* pShareAction) {
    if (!pShareAction) return;

    ZoomVideoSDKShareStatus status = pShareAction->getShareStatus();
```

The canvas used to display the share comes from the same object, through `pShareAction->getShareCanvas()`, and is checked for null before use. It must not come from `user->GetShareCanvas()`, which does not work for remote screen shares.